**Standalone Claude Design: what to check before it closes**

Standalone Claude Design at claude.ai/design is closing. Before it does, admins on Team and Enterprise plans should open Organization settings > Artifacts and check that two settings are on: Artifacts and Design systems. Having both on lets users migrate their design systems, the brand and component foundations that their projects draw on. Enterprise admins need particular care here, because Design systems is off by default on Enterprise plans.